When a Claude Console organization holds both purchased credits and credits granted by a linked Claude plan, covered usage consumes the plan's credits before touching the purchased ones. Requests from any person holding an API key in that organization reduce one common balance. This spending order and sharing apply to the monthly API credits that Max, Ultra, and Team plans include.